Members of the Model Context Protocol (MCP) project receive GitHub organization membership with triage rights. They can be assigned issues and pull requests, and they can use review commands such as this one:

```
/lgtm
```

A Member may also open pull requests on the MCP specification repository. The role makes its holder eligible to serve as a WG Lead (Working Group Lead) or an IG Facilitator (Interest Group Facilitator).